Recorded calls and chat threads show how people at a company really talk, which helps reveal patterns but does not lay down rules. For that reason they are weighted at 0.6 rather than the 1.0 given to official brand guides. Examples include Gong recordings of top performer calls, notes from brand strategy sessions, customer success call transcripts and Slack #brand channel discussions about tone. Successful sales calls are singled out as especially relevant. The discover-brand skill of Tribe AI's Brand Voice plugin calls this class of implicit brand evidence CONVERSATIONAL.